Append-only history is the way to continue a conversation with current Claude models through the Claude API. New turns are added to the end, and what came earlier stays as it was. Each assistant turn is appended exactly as the API returned it. That includes its thinking blocks, the parts of a response that carry Claude's thinking, which are passed back unchanged.